**`continue: false` combined with exit code 2 in Claude Code hooks**

`continue: false` is a JSON output field that a Claude Code hook can print on stdout. When the hook also exits with code 2, the blocking exit code, the result depends on the event. On events such as `Stop` and `SubagentStop`, the field takes precedence over the exit code, so Claude or the subagent ends its turn. Omit the field if the goal is to keep Claude or the subagent working. `PreToolUse` behaves differently: the tool call remains blocked whether or not the field is present.